The developer of a travel-planning chatbot asks for cache troubleshooting data only on turns that look suspicious. Each time, the Claude API reports `previous_message_not_found`, even though the earlier message ID is correct and the earlier request carried the `cache-diagnosis-2026-04-07` beta header.

The cause is how cache diagnostics records requests. Since September 9, 2026, the API stores a request's fingerprint, the record that a later turn refers back to, only when that request includes the `diagnostics` object. A request with only the header is accepted, but nothing is stored for it. A later turn whose `previous_message_id` points at that request has no fingerprint to find.

The fix is to include `diagnostics` on every turn of the Messages conversation. The first turn has no predecessor, so it sends:

```json
"diagnostics": {"previous_message_id": null}
```

Each later turn also carries `diagnostics`, with `previous_message_id` pointing at the earlier message.